The stop reason `"schema_enforcement_failed"` reports that the output of a Claude API turn never matched the schema. A manual streaming tool loop handles it by raising an error and running no tools for that turn. In Python, the check goes after `stream.get_final_message()` has produced `response` and before the loop gathers any `tool_use` blocks from `response.content`.

```python
if response.stop_reason == "schema_enforcement_failed":
    raise RuntimeError("output never matched the schema")
```